On Microsoft Foundry, the beta Create Skill Version method of the Claude API is called at the Foundry resource's `services.ai.azure.com` host, under the `/anthropic` prefix. It posts the skill's files as multipart form-data. The request authenticates with an `api-key` header rather than an `Authorization: Bearer` header.

```bash
curl https://$ANTHROPIC_FOUNDRY_RESOURCE.services.ai.azure.com/anthropic/v1/skills/$SKILL_ID/versions \
    -H 'Content-Type: multipart/form-data' \
    -H 'anthropic-version: 2026-10-21' \
    -H "api-key: $ANTHROPIC_FOUNDRY_API_KEY" \
    -F 'files[]=@/path/to/file'
```